**Q: I have four `@tool` functions. What exactly goes in `mcp_servers`, the functions themselves?**

A bundle of them goes there. In the Python Claude Agent SDK, `create_sdk_mcp_server()` gathers `@tool`-decorated functions into one server object, and that object is the value you place in the `mcp_servers` option of `ClaudeAgentOptions`.

The guided demo in Anthropic's agent-sdk-workshop repository does this with its own four research tools. Each one is defined as an async function in `tools.py`, and `create_sdk_mcp_server()` bundles them at the bottom of that file. The resulting server is registered under a name:

```python
mcp_servers={"research": research_server},
```

The key `"research"` names the server, and `research_server` is the bundle that holds the tools.